**My OAuth library defaults to `client_secret_basic`, and our keys are EdDSA. Are those on the supported lists for Claude sign-in's token endpoint?**

Neither is listed. For signing in with Claude (beta), the token endpoint is `https://auth.claude.com/v1/oauth/token`, and the discovery field `token_endpoint_auth_methods_supported` contains three methods: `private_key_jwt`, `client_secret_post`, and `none`.

The algorithms for client authentication are in `token_endpoint_auth_signing_alg_values_supported`, twelve in all:

- `ES256`, `ES384`, `ES512`
- `PS256`, `PS384`, `PS512`
- `RS256`, `RS384`, `RS512`
- `ML-DSA-44`, `ML-DSA-65`, `ML-DSA-87`

Override the library's default with one of the three methods, and sign with a key that fits one of those algorithms.